**Which sub-transactions a rule claims in TRES Finance**

Deciding exactly which sub-transactions get aggregated comes down to four values: the wallet (internalAccount), the asset key, the platform and the direction (balanceFactor). When those four catch too much, optional filters on fees, methodIds, subtxType, amount bounds or counterparties tighten the selection. This combination of four keys plus optional discriminating filters is the definition of a rollup rule in TRES Finance, as described in the tres-rollup-rules skill for Claude Code.